**Enabling code lookup for a console-managed organization**

To have Claude find sign-in codes in connected apps like email, an organization that manages Claude Desktop on third-party (3P) through the Enterprise Admin Console leaves `builtinBrowserSignInCodesEnabled` unset and works in the console. Before enabling it, the admin should know that found codes travel to the inference provider with the rest of the conversation and remain in the on-device history. Devices need version 20.10192.0 or later. The first step is to turn on the built-in browser, and the second, in that same section, is to turn on the switch labeled **One-time sign-in codes**.